**The session's agent only allows `example.com`. If I list `example.org` on a subagent's web search entry, that subagent gets both sites, right?**

It doesn't. In a Claude Managed Agents (beta) multiagent session, an agent in the `predefined_agents` list of `subagents` can narrow what a web tool reaches but can never widen it. When that agent sets its own `allowed_domains`, the tool reaches only hosts covered by both its list and the list of the session's agent.

A subagent list of `["example.org", "docs.example.com"]` therefore yields only `docs.example.com` and its subdomains, since `example.com` covers its subdomains and nothing covers `example.org`. Listing `example.org` alone leaves no overlap, and every call then fails with `url_not_allowed`. For the subagent to reach `example.org`, the session agent's `allowed_domains` has to cover it as well.